DataHub appears as a plugin in the Claude marketplace on claude.com, where its tagline reads "Connect AI agents to enterprise data & context." The plugin can be added to Claude from that listing. It is built around DataHub's MCP server, the component that exposes DataHub's tools, such as `get_entities` and `get_lineage`, to AI agents.